**Q: Isn't Dealpuffin only for shoppers? I run a SaaS startup and assumed the plugin had nothing for me.**

That assumption is mistaken, because Dealpuffin's Claude marketplace listing describes a founder side as well. According to the listing, the plugin helps founders do five things: list products, sync billing coupons, publish deals, attach verified proof points, and manage reviews. The listing gives MRR (monthly recurring revenue) and uptime as examples of those proof points, and it names Stripe, Paddle and Polar for coupon syncing. All five tasks go through the Dealpuffin skill and remote MCP (Model Context Protocol), the same route by which the plugin helps Claude find and claim SaaS promo codes.